A volunteer coordinator at a community advice clinic sees people every week who have legal trouble and no way to get help. Reading about new AI tools for law firms, he wonders whether any part of the effort is aimed at people like his visitors.

Anthropic addressed this in its article "Claude for the legal industry." Alongside 20+ new MCP connectors and 12 new plugins for legal work, Anthropic announced that it was partnering with the Free Law Project, the Justice Technology Association and others working to put legal help within reach of people who can't currently access it. The Free Law Project also appears among the article's public service connectors, which are links between Claude and outside systems. That connector links Claude to CourtListener's millions of US court opinions, PACER dockets, judge profiles, oral arguments and citation data.